**Fetching the file behind one eligibility list version**

A platform that needs the actual file of a particular eligibility list version, and that Anthropic has approved for this, retrieves it from the Claude API with a GET request. The path is `/v1/user_profiles/eligibility_lists/{eligibility_list_id}/content`, with the version's ID filled in. Platforms without that approval cannot make the call. The Claude API names this operation Download Eligibility List, and it is a beta endpoint that requires the `anthropic-beta` value `platform-efs-attestation-2026-11-05`.